# Decision guide: which input tokens can a Claude API request drop?

When input dominates a Claude API bill, identify what fills the context and answer the matching question.

**Is a large reference document pasted into every prompt?**
Move it behind a tool or skill so that Claude retrieves it as needed. Keep it in the prompt in two cases. One is when each call draws on most of the document rather than a single section. The other is when your eval shows misses on cases that turn on rules the model must now go and look for.

**Are there many tool schemas, or very heavy ones?**
Use tool search with `defer_loading`, which lets the model search for tools instead of receiving every schema up front. Measure the schemas first: below roughly 10K tokens of schema, the search step is pure overhead and the lever should be skipped.

**Do images, PDFs or big files ride along in context?**
Downscale each image to the resolution that the task requires. For tables and PDFs, combine the Files API with code execution, so that extraction and computation happen in a sandbox. Where the job involves nothing to extract or compute, the sandbox contributes extra tokens and nothing else.

**Can users submit input of any length?**
Put token counting in front of the request as an ingestion gate, so the size of the input is known before it is sent for processing.

| Cost source | Lever | Reason to skip |
|---|---|---|
| Reference document | Tool or skill | Most of it is needed per call, or the eval misses rule-dependent cases |
| Tool schemas | Tool search with `defer_loading` | Under roughly 10K schema tokens |
| Tables and PDFs | Files API plus code execution | Nothing to extract or compute |
| Unbounded user input | Token counting gate | |